**We switched off Cowork and auto mode for the whole organization last month, so Claude Duet is disabled too, right?**

No. Turning off Cowork for your organization doesn't affect Claude Duet, and turning off auto mode doesn't affect it either. Other settings control it. Claude Duet for Mac follows your organization's Claude Duet setting, which must be on for Team and Enterprise plans (Enterprise is in private beta). Its apps and folders features follow your organization's Computer use setting for Claude Desktop, found in Organization settings > Capabilities > Claude Desktop > Computer use and off by default. Check those two settings to see what members can do with Claude Duet.